A team on GitLab that wants Claude to handle issues, comment on merge requests, and check pipelines gets those abilities by way of GitLab's API. A team on GitHub that wants Claude working on branches and pull requests, doing review, and following up on CI gets them by way of the Claude GitHub App. Both setups fall under the code category of Claude Tag connectors, where the recommended grant is read and write.